The configuration interaction audit in the Claude Security plugin for Claude Code limits its analysis to connected combinations, meaning options that the code links through something like a shared predicate or a shared enforcement point. Each connection is recorded together with the connecting code. Moving up from pairs of options to triples has one trigger: a pair analysis exposes a third option term in the same guard. The audit never reaches triples by blind enumeration.